`-key-id` tells `cma-server-admin revoke-key` which environment key to revoke in self-hosted Claude Managed Agents. Environment keys are what workers authenticate with, and a database restore makes keys revoked after the backup valid again. Run the command once for each key that you had revoked, giving the key's ID as `-key-id` and its environment's ID as `-env`:

```bash
echo "$ANTHROPIC_API_KEY" | ./cma-server-admin revoke-key \
  -base-url http://127.0.0.1:8400 -env env_01595EKxaaTTGwwY3kyXdtbs \
  -key-id etok_01AbCdEfGhIjKlMnOpQrStUv -key-file -
```